An IT administrator at a property management company keeps an inventory of the outside services that staff tools talk to. A leasing agent has asked to add a legal plugin to Claude, and the administrator needs the address for that inventory.

The plugin in question is AI Lawyer, from the Claude marketplace. Under "What's included", its listing shows one connector, the component that links Claude to the outside service. That connector carries the same name as the plugin, AI Lawyer, and it connects to this host:

```
mcp.ailawyer.pro
```

So the inventory entry reads: plugin AI Lawyer, connector AI Lawyer, host mcp.ailawyer.pro. The other items in the bundle are five skills, named case-organization, contract-review, document-drafting, get-started and legal-research.